Retrying an identical response to a Safety Case is safe, because the Safety Cases API (beta) answers 200 and leaves everything as it was. Trying to replace the answer doesn't work. The first response that reaches Anthropic is the one that counts, and it makes no difference whether it arrived as a file or over the API. Any other valid response to the closed case gets a 400 error whose `error.details.error_code` is `case_closed`.